Farid's internal dashboard claims that someone set the company's spending cap at fifty thousand dollars, while his manager insists it was five hundred. His code printed the number from the record with a dollar sign in front.

The record came from the Claude Compliance API activity `platform_spend_limit_created`, which means an org-level fixed-dollar spend limit was created. Despite its name, the `limit_usd` field holds the threshold in USD cents, not dollars, so `50000` is $500. Farid divides by 100 before displaying it.

```
GET /v1/compliance/activities?activity_types[]=platform_spend_limit_created
```

The same record can tell him what happens at the threshold: `limit_action` is the action taken when the limit is reached, either `notify_only` or `notify_and_pause`. Both `limit_usd` and `limit_action` are optional and can be null, so the dashboard should check that each is present first.